Once a Compliance Access Key or Admin API key is exposed, delete it right away, and rotate any downstream credentials within its reach. To see what it did on the Claude Compliance API, narrow the Activity Feed:

```
GET /v1/compliance/activities?activity_types[]=compliance_api_accessed
```

In your own client, keep the results where `actor.type` is `api_actor` and `actor.api_key_id` equals the compromised key's ID. Treat the findings as possibly incomplete, since certain calls are never written to the feed even when they succeed. Seeing no `compliance_api_accessed` activity is not evidence that nobody used the key.